A treasury analyst at a regional bank spends her week pricing bonds, checking the shape of yield curves and occasionally weighing a currency trade. Her firm already pays for LSEG data, and she wonders whether Claude can work with it directly.

The LSEG Financial Analytics Plugin is built for this. It is a partner-built plugin in Anthropic's `anthropics/financial-services` GitHub repository, under `plugins/partner-built/lseg`. It uses LSEG financial data and analytics for five kinds of work: pricing bonds, analyzing yield curves, evaluating FX carry trades, valuing options and building macro dashboards. Her bond, curve and currency tasks all fall on that list. To use it she needs access to the LSEG MCP Server with valid credentials and LSEG data entitlements for the relevant product offerings. The repository states that nothing in it constitutes investment, legal, tax or accounting advice.